The Binder Gauntlet back-test in Anthropic's life-sciences repository scored nine known PD-L1 binders, counting each antibody once, on mean ipSAE interface confidence across fast ESMFold2, full ESMFold2 and Protenix. Five scored with the binder anchors: natural PD-1 (0.83), engineered PD-1 (0.84), avelumab's Fv or variable region (0.83 and 0.82 in two orientations), the de novo binder DBL2_02 (0.81) and BMS-936559's Fv (0.64, 0.68). DBL1_03 was marginal at 0.34; the full ESMFold2 configuration placed it on all five seeds (0.57–0.66), and neither other program did. Six of nine thus sat above every negative, DBL1_03 by only 0.10.